**Session thread stream: preview behavior matches the session-level stream**

A session thread stream in Claude Managed Agents (beta) handles live previews exactly as the session-level stream does. Its `event_deltas[]` opt-in parameter takes `agent.message` and `agent.thinking`, and other values return a 400 error. The `event_start` event, which announces an upcoming event, and the `event_delta` event, which carries a text fragment, keep the same shape. Accumulate and reconcile, meaning collect fragments and then replace them with the buffered `agent.message`, applies unchanged. One rule matters once several streams are open: give each stream connection an accumulator instance of its own.